**How long does the prompt cache behind Claude Code last? Is it always five minutes?**

Five minutes is one of two choices. The time to live (TTL) determines how long a gap between requests the cache can survive, and the API provides a five-minute TTL and a one-hour TTL. With the one-hour option the cache stays warm across longer breaks, but cache writes are charged at a higher rate. The TTL measures inactivity, not total age: each request that hits the cache resets the timer, so an active Claude Code session keeps its cache under either option.